# Review notes: express admin setup for a Claude connector

This review covers an authorization server that adds express admin setup to Enterprise Managed Auth (auto-connect, available on Claude Team and Enterprise plans). In express setup, Claude requests the `ema_issuer:manage` scope, exchanges the code for a token, and sends the issuer once to the setup endpoint:

```http
PUT /ema/trusted-issuer HTTP/1.1
Host: auth.example.com
Authorization: Bearer setup-access-token
Content-Type: application/json

{"ema_issuer": "https://identity.anthropic.com/issuers/<issuer-id>"}
```

**Comment 1: any user can approve the scope.** The server has to refuse `ema_issuer:manage` when the approver isn't a workspace administrator. It also has to refuse the scope for another client, or when the redirect URI doesn't match in full.

**Comment 2: the setup endpoint accepts every valid token.** A token from an ordinary sign-in must be rejected at this endpoint, and an ordinary sign-in must not be granted the scope.

**Comment 3: `ema_issuer` is stored unchecked.** Refuse an issuer registered to another customer's workspace, using the error `issuer_in_use`. Refuse any issuer that is neither a Claude issuer URL nor the workspace's own single sign-on issuer. A refusal changes nothing and returns a `4xx` status with `error` and `error_description`, which Claude shows to the administrator.

**Comment 4: a second run adds to the issuer list.** Running setup with a different issuer should replace the current ones.

**Comment 5: tests are missing.** Confirm that an administrator gets a passing connection test with each kind of issuer, Claude-issued and identity provider-issued. Confirm also that every redirect back to Claude carries `iss` as the server's metadata advertises.